**Briefing: the Vercel fireside at Code with Claude**

*Session.* "Architecting for model step-changes" was a fireside conversation at Code with Claude. Its page on claude.com offers a recording to watch.

*Participants.* Guillermo Rauch of Vercel sat down with Angela Jiang of Anthropic.

*Subject.* The conversation was set up to unpack how Vercel architects for model step-changes. In the session description, the arrival of Opus 4.5 serves as the example of such a moment: a new model lands, and a platform team has to be ready for it.

*Opening claim.* The description begins with v0, which it presents as the case for Vercel's approach. It states that when Opus 4.5 landed, v0 was ready on day one, "not by luck, but by design." The claim has two parts. One concerns timing, namely that v0 was ready on the first day. The other concerns cause, namely that the readiness was designed and did not come about by chance. Both are the session description's account of v0 and Vercel.

*Topics listed for the conversation.*

1. The bets that paid off for Vercel.
2. The bets that didn't pay off.
3. What becoming an "agent-pilled company" actually looks like inside a frontier platform team.

The phrase "agent-pilled company" appears in quotation marks in the session description, which ties it to life inside a frontier platform team.